**I'm writing my first Claude Code plugin, and I really don't want to publish a whole marketplace just to try each little change. Is there a shortcut?**

Yes. While you're developing a Claude Code plugin, use the `--plugin-dir` flag to load it straight from its folder. No marketplace is involved.

A marketplace is a catalog, defined by a `.claude-plugin/marketplace.json` file, that lists plugins and where to fetch them, and most installed plugins arrive through one. A plugin itself is just a directory of components such as skills, agents, hooks, and MCP servers, so Claude Code can load that directory directly. Publishing through your own marketplace or Anthropic's directory becomes relevant later, when you want to share what you built.